Putting a branded frame over a user's face in Zoom Apps SDK camera mode means drawing the self video first as a background and the graphics above it. The Zoom plugin's quick start (Anthropic's knowledge-work-plugins repository) gives `drawParticipant` the user's `participantUUID`, the origin `x: 0, y: 0` and the full virtual camera frame size, adds the frame with `drawImage`, and shows `drawWebView` as an optional overlay. The values 1, 2 and 3 that stack them are passed as `zIndex`.

```javascript
await zoomSdk.drawParticipant({ participantUUID: myUUID, x: 0, y: 0, width: rtWidth, height: rtHeight, zIndex: 1 });
await zoomSdk.drawImage({ imageData, x: 0, y: 0, zIndex: 2 });
await zoomSdk.drawWebView({ x: 0, y: 0, width: rtWidth, height: rtHeight, zIndex: 3 });
```